**People using our Claude API writing tool stare at a spinner until the entire reply pops in. Anything obvious we're missing?**

Streaming, which delivers the response as it is produced instead of all at the end. Your app meets both conditions that make it worth proposing: the code doesn't stream today, and a person is watching the response arrive.

Set expectations correctly when you pitch it. Streaming shortens the wait people feel more than it shortens the total time, so don't promise that the full reply will complete much sooner. It also gets the same scrutiny as any other latency change: call it a win only after your eval shows quality held and a measurement on your own workload shows the wait fell.